An operations manager dictated four cost figures during setup and wants to check for typos before anything is saved. In the Claude for Manufacturing plugin's `onboarding` skill, Claude shows the values once, for exactly this check. The approval draft contains a section headed "Commercial rates — internal, check these before you say yes", listing each rate's value.

That section is the only place in the conversation where the numbers are restated. The question asking for his yes names the rates without their values, and so does everything else, including the confirmation after the write. Once he approves and the rates are saved, he sees a message such as "labor rate is confirmed in the plant profile", with no figure attached. If he wants to compare the numbers against his notes, the approval draft is the place to do it.